**`manual` marketplaces and where uploads come from**

A `manual` marketplace in Claude Enterprise holds plugins that were uploaded rather than synchronized from Git. Its owner determines the upload route. An organization-owned one accepts uploads in claude.ai and through the Plugins API, and it is the only kind the API can upload to. A member's personal one takes uploads in claude.ai. One organization-owned `manual` marketplace is special: the library marketplace, which receives any upload that names no marketplace and is created the first time something is uploaded to it.